Priya is writing a thin wrapper function for her team's internal tools portal that fetches the members of their Anthropic organization. Before fixing the function's signature, she wants to know every option a caller could need.

The beta List Users endpoint of the Claude API, `GET /v1/organizations/users`, takes five query parameters, and all of them are optional:

- `after_id` and `before_id` are pagination cursors that return the page after or before a given object.
- `email` filters by user email.
- `limit` sets how many items come back per page.
- `roles[]` filters by organization role, with accepted values that depend on the organization type.

Priya's wrapper can expose these five as optional arguments and send only the ones a caller supplies. A request with none of them is valid and uses the default page size of 20.